Some work sent to Claude does not need an immediate answer, and running it as live queries costs more than it has to. For such non-time-sensitive tasks, Anthropic announced on October 8, 2024 a way to handle large numbers of queries asynchronously and more cheaply. That addition to the Claude Platform is called the Message Batches API, and Anthropic described it as "powerful" and "cost-effective."